**Q: Our usage reports show the Claude bill climbing and one workspace eating most of the capacity. Reporting aside, what levers exist?**

Two Claude Platform features address those problems. For cost, batch processing gives a 50 percent discount on batch requests. For capacity, the Rate Limits API reads your organization's configured rate limits and sets workspace rate limits, so you can put a limit on the heavy workspace programmatically. To check how much traffic runs as batch, filter the legacy Usage and Cost API's usage endpoint, `/v1/organizations/usage_report/messages`, with `service_tiers[]=batch`. The same endpoint accepts `workspace_ids[]` to narrow results to the workspace you're watching.